# Hypothetical incident review: a fallback route bypassed a customer's EFS workspace

**Setting.** An imagined platform runs on Claude Platform and serves a customer, Northgate, that holds its own Amazon S3 bucket under Enterprise Frontier Safeguards (EFS). Northgate has a linked workspace, meaning one that was created for Northgate's user profile.

**What happened.** The platform's router had a default route for customers missing from its lookup table. A deploy dropped Northgate's entry, and its requests went to a general workspace that was not linked to any customer. Those requests were accepted, since an unlinked workspace takes a customer's requests like any others. Northgate's data was handled with that workspace's key, bucket, and retention settings instead of the ones set up for Northgate.

**Why it was noticed late.** Northgate saw no new objects and waited. It had been told, correctly, that new objects can take a while to appear.

**Fixes.**

- The router now refuses to send a bucket-holding customer's request anywhere except that customer's linked workspace.
- The customer's user profile ID goes on every request, including the test requests that are sent before real traffic.

**Customer briefing, rechecked.** The team confirmed that Northgate had received all four items that such a customer should hear:

- Anthropic doesn't notify it of a Safety Case and the platform can't respond for it, so Northgate sets alerts for new files and answers with a response file.
- New objects can be slow to show up in the bucket.
- A request for more time must reach the platform before the Safety Case's 7-day response period ends.
- On Claude Platform, its Transcripts exclude the platform's system prompt, tool definitions, MCP server definitions, and output schemas.